A car-maintenance chatbot lets shop owners type site patterns into a settings form, and one owner enters `ex*.com` hoping to cover several similarly named sites. The developer needs validation rules for the form before those patterns are passed to Claude's web search.

In `allowed_domains` and `blocked_domains` entries for Claude's web tools, an asterisk is permitted only in the path after the domain. `example.com/*` and `example.com/*/articles` are valid. `ex*.com` and `*.example.com` are not, because the wildcard sits in the domain itself. The Claude API rejects invalid domain formats at request time with a 400 `invalid_request_error`, so one bad entry fails the request.

```json
{
  "type": "web_search_20250305",
  "name": "web_search",
  "allowed_domains": ["example.com/*/articles"]
}
```

The form should refuse any `*` that appears before the first slash and ask the owner to enter each site separately.